**The Web Client View Preflight Runbook in the Zoom Plugin**

Anthropic's knowledge-work-plugins repository on GitHub holds a Zoom plugin under `partner-built/zoom-plugin`. It is a Claude plugin for planning, building and debugging Zoom integrations. One of its files, `skills/meeting-sdk/web/client-view/RUNBOOK.md`, is titled "Meeting SDK Web Client View 5-Minute Preflight Runbook". A preflight here means a short round of checks, and the runbook opens by saying when to run it: "Use this before deep debugging."

The runbook is explicit about its own status. The entrypoint of the skill is `SKILL.md`, and the runbook is an operational convention that is recommended but is not a required skill file. It also carries a warning about names. SDK and API names can drift from one version to another, so a developer should validate the current names against the docs or raw-docs before a release.

Its first check concerns the integration surface, meaning the part of Zoom that the project is really built on. The developer confirms that the project is a Meeting SDK embed path for Web Client View, and not one that relies only on a REST `join_url`. With that settled, the runbook advises an order for interface work: choose the default, full UI first, and move to a custom UI after joining and starting meetings is stable.

The same step adds a caution about platforms. The runbook names Web, React Native and Electron as wrapper platforms and says that they require extra runtime and bridge checks.